**"Unknown command" even though similar commands were listed in Claude Code**

Claude Code can report "Unknown command" right after its `/` menu displayed commands that resemble your text. The sign to look for is that none of those entries was highlighted, so `Enter` sent your characters unchanged. To run one of the near matches, move to it with the arrow keys or pick it with `Tab`. This pattern of listed matches with no highlight is how the Claude Code command menu responds to a typo in the command name.